**Version 0.4.0 of the Anthropic TypeScript Foundry SDK**

Version 0.4.0 of the Anthropic Foundry SDK for TypeScript was released on 2026-06-18 with one feature, a change to streaming. It made the SDK parse partial tool JSON input lazily. Partial tool JSON input is the still-incomplete JSON input for a tool during a stream, and lazy parsing means that the parsing is deferred instead of being done eagerly.